`anthropic-efs-ingest` is an example of a fixed IAM role name, and an Enterprise Frontier Safeguards (beta) bucket on Amazon S3 with such roles can't receive Transcripts and Safety Cases. Trying again doesn't help, and you must not use the setup file to update that bucket's setup. Change to a new bucket, then select it under both **Sealed Safety Data storage** and **Safety Case and Transcript storage** before you save. On Claude Platform on AWS, ask your Anthropic account team before doing anything else.